**Preparing a computer for cloud sessions**

Before a Claude Code cloud session on a Pro, Max, Ultra, or Team plan can use your machine, Claude Desktop needs setup. Your working folder must be in the **Folders** list, and **Add folder** puts it there. **Let cloud sessions use this computer**, under **Cloud sessions on this computer**, must be on and confirmed with **Allow**. The dropdown **Use Remote Control from your phone and other devices** must read **Continue and start new sessions** or **Only start new sessions**. On Windows, check under **Folders** for a line explaining a failure. Everything sits in the **Remote Control** group of **Settings > Code** or **Settings > Claude Code**.